**Q: I assume the process-optimization skill in Anthropic's Operations plugin only applies if I say one of a few exact phrases. Is that right?**

No. The skill's description does list trigger phrases, meaning wording that signals the skill is relevant: "this process is slow", "how can we improve", "streamline this workflow", "too many steps" and "bottleneck". The description then adds a broader condition, which is that the skill also applies when the user describes an inefficient process they want to fix. An account of a slow approval routine that you want repaired therefore meets the stated condition even if none of the five listed phrases appears in it.